# The permissions model in Claude Cowork

Handing Claude a substantial piece of work in Cowork depends on knowing what it will do on its own and what it will ask about first. Three rules settle this.

The first concerns the working folder, the folder a user picks for a task. Picking it is itself the grant of permission: Claude is automatically authorized to read and write there. It can open files, edit them, create new ones and organize them. A file attached to a message is something Claude reads, whereas a working folder is also the place where Claude saves finished work.

The second concerns actions that touch the outside world, such as sending an email, posting a message or sharing a file. Cowork has two permission modes that treat these differently:

| Mode | Default? | Before an email, post or share |
|---|---|---|
| "Ask before acting" | Yes | Claude pauses for the user's okay before each one |
| "Act without asking" | No | Claude does not pause |

Because "Act without asking" removes those pauses, a user should switch to it only for tools and tasks they trust.

The third rule holds regardless of mode. Claude always asks before permanently deleting a file, and that prompt can't be skipped. A user who has switched to "Act without asking" will no longer be asked to approve an outgoing email, yet will still be asked before a permanent deletion.